**No version number in the name, so is Claude Mythos Preview exempt?**

*I read that "Claude 4.7 and later" refuse custom sampling settings. Mythos Preview isn't numbered like that, so I figured my `top_p` tweak would go through. Fair assumption?*

Unfortunately not. For `temperature`, `top_p` and `top_k`, the Claude API handles Claude Mythos Preview the same way as Claude 4.7 and later models. Setting any of the three to a non-default value gets a 400 error, and this happens even on API versions older than `2026-10-21`. Moving to `2026-10-21` doesn't help either, because that version removed the three parameters and returns a 400 error for requests that include them. Take `top_p` out of your Claude Mythos Preview requests and describe the behavior you want in the prompt.